**First week with the Claude API, and people keep saying "alias" and "snapshot" when they talk about model names. Where is that explained? I'm trying to configure Claude Mythos 5.1.**

Claude model naming and versioning involves three things: model IDs, aliases and pinned snapshots. The Claude Platform page "Model IDs and versioning" explains how they work: https://platform.claude.com/docs/en/about-claude/models/model-ids-and-versions.

For your configuration, the model ID, meaning the string that identifies the model, depends on the platform. Claude Mythos 5.1 is `claude-mythos-5-1` on the Claude API, Microsoft Foundry and Claude Models on Google Cloud (both Google managed and Anthropic managed). Amazon Bedrock uses `anthropic.claude-mythos-5-1`, and Amazon Bedrock (bedrock-runtime) uses `global.anthropic.claude-mythos-5-1`. Access requires that your organization is verified through one of Anthropic's verification programs.